`event.partial_json` and `event.text` are the payload attributes of two events in the Anthropic Python SDK's `client.messages.stream(...)` iterator for the Claude API. An event whose `type` is `"input_json"` holds one fragment of a tool's input in `event.partial_json`, and an event whose `type` is `"text"` holds response text in `event.text`. Tool input fragments arrive immediately when the tool definition sets `"eager_input_streaming": True`, the option that streams inputs as they are generated.

```python
for event in stream:
    if event.type == "text":
        print(event.text, end="", flush=True)
    elif event.type == "input_json":
        print(event.partial_json, end="", flush=True)
```